**Q: When I update a Claude Managed Agents agent's multiagent settings, must I resend everything, or will the parts I skip survive?**

They survive if both the stored `multiagent` and the one you send have type `multiagent_20261001`. Claude Managed Agents (beta, header value `managed-agents-2026-04-01`) then merges the two level by level, and omitted keys retain their stored values.

Three cases behave differently. An object whose `type` differs from the stored one replaces that object, with its omitted keys taking defaults. A `predefined_agents` list (the saved agents available to subagents or workflows) overwrites the stored list, so include every agent you want to keep. A key sent as null takes its default.

Each object you send needs its `type`, and an enabled `advisor` needs its `model`. Other validation runs against the merged result.